# Glossary of Doppel's platform

**Doppel.** A small software company in North America whose unified platform stops phishing and other social engineering aimed at people and, increasingly, at AI agents acting on their behalf. Anthropic's case study on the company counts more than 300 customers, including dozens of the Fortune 500: CISO-led enterprise security teams in financial services, healthcare, defense, tech, retail and more. The Anthropic product it lists for Doppel is the Claude Agent SDK.

**Detection funnel.** The path every email takes. Fast machine learning models do the first screening. A small LLM then analyzes suspicious messages more deeply, covering content, sender behavior and authentication, links and attachments, and known attacker infrastructure.

**Verdict.** The label each email receives, which is malicious, spam, graymail or benign, accompanied by an explanation in plain language.

**Takedown request.** After a malicious verdict, Doppel follows the sender domains and links to where they originate. It can request takedowns of related infrastructure where it is authorized to do so.

**Investigation agent.** An agent that looks further than a standard scan to learn what a suspicious site is really doing.

**Pivoting.** The investigation agent's use of something unique to a threat actor, for instance a dedicated server, a phishing kit or a phone number, to locate related sites and infrastructure.

**Doppel Threat Graph.** The map of attacker infrastructure that the funnel's small LLM consults. The investigation agent returns what it confirms to the graph, so the next investigation starts with more of the actor's infrastructure already mapped.

**Self-healing system.** Doppel's defense that learns from real-world email threats. Within it, Claude diagnoses detection failures, helps identify the pattern behind an attack and suggests changes that help Doppel catch similar threats in the future.